**I'm choosing a model for jobs that get kicked off in the evening and reviewed the next morning. Claude Fable 5.2 seems quiet while it works. Is that a bad sign?**

For that workload it isn't a drawback. Claude Fable 5.2 works well on long-running asynchronous tasks, and Anthropic recommends it for work where nobody needs frequent updates, which describes an overnight job.

The quietness you noticed is known behavior: Claude Fable 5.2 sometimes writes little user-facing text during long runs of tool calls. Frequent updates matter most in interactive settings, where someone is watching. Prompts and harness reminders can increase them there, though you should still expect several tool calls between updates.